**User messages during an async wait after `end_turn`**

An async tool call on the Claude API can still be running after Claude ends its turn, and the user may write during that time. With no result ready, the application forwards the user's message normally and the call remains running. With a result ready, the `tool_result` block goes first and the user's text follows in the same message. Claude Haiku 5.5 is handled differently: its ready result goes in a separate request, ahead of the text.